**Default traffic routing for Anthropic's commercial products**

Default traffic routing for Claude Enterprise, the Anthropic API and Anthropic's other commercial products allows Anthropic to send customer traffic to select countries in the US, Europe, Asia and Australia. This default applies unless something else has been agreed upon or the customer instructs otherwise. Routing and storage are separate matters: wherever traffic is routed, the data itself is stored in the US.